An engineering manager is splitting work between a server developer and a mobile developer for a Flutter app that offers live music lessons, and he needs the order of events in a call from start to finish. The Flutter Video Sessions use case in the partner-built Zoom plugin for Claude describes a typical flow of four steps for an app using the Zoom Video SDK. First, the backend signs a short-lived Video SDK JWT (JSON Web Token). Second, the Flutter app initializes the SDK and binds event listeners. Third, the app joins the session and activates media and helpers, which drive features such as chat, share, recording or transcription. Fourth, the app leaves and cleans up explicitly. Token signing goes to the server developer, and the other three steps go to the mobile developer.